After a week of testing an agent on the repository for a board-game rules wiki, a hobbyist developer finds that the old conversations are still stored. He had expected them to vanish once the work ended.

That behavior is by design in Claude Managed Agents. Sessions are stateful resources, and a session's transcript persists until the developer deletes it. GitHub access, a beta feature under the header `managed-agents-2026-04-01`, is not eligible for zero data retention (ZDR). A single exception exists: self-hosted Managed Agents under Legacy ZDR.

The data-handling status applies to these endpoints:

- `/v1/agents`
- `/v1/sessions`
- `/v1/environments`

To get rid of the test transcripts, the hobbyist has to delete them himself, because they remain until he does.